A continuous-integration dashboard lets an agent trigger the team's test runner, which hands back one sentence: "All 42 tests passed." In a first draft, the developer assigns that sentence straight to the reply's content field.

Claude Managed Agents expects a different shape. The test runner is a custom tool, a function executed by the client, and its output travels in a `user.custom_tool_result` event. That event's `content` is an array of blocks, not a bare string, so the sentence is wrapped in a text block. Beside it, `custom_tool_use_id` names the call being answered. In the TypeScript SDK:

```typescript
await client.beta.sessions.events.send(session.id, {
  events: [
    {
      type: "user.custom_tool_result",
      custom_tool_use_id: "sevt_abc123",
      content: [{ type: "text", text: "All 42 tests passed." }],
    },
  ],
});
```

Here `sevt_abc123` stands for the `id` of the `agent.custom_tool_use` event that requested the run.